**Q: My Claude tool's description reads "Gets the stock price." What would a strong rewrite say?**

This `get_stock_price` description is a good model for a Claude API tool:

```json
"description": "Retrieves the current stock price for a given ticker symbol. The ticker symbol must be a valid symbol for a publicly traded company on a major US stock exchange like NYSE or NASDAQ. The tool will return the latest trade price in USD. It should be used when the user asks about the current or most recent price of a specific stock. It will not provide any other information about the stock or company."
```

Each sentence has a job. The first gives the purpose, and the second restricts valid tickers to major US exchanges. The third names the output and its currency, the fourth says when to call the tool, and the last marks its limit. Your version supplies only the purpose.